**Q: Can Claude Cowork watch our requests channel and pre-draft answers, without sending anything until I've looked?**

Yes, with a scheduled task, which is a recurring job in Cowork. Type `/schedule` in the prompt or open Scheduled in the Cowork sidebar. For example:

```
/schedule Every hour, check #analytics-requests for new questions, run /write-query on each one, and write the draft answer to Analytics/Inbox/<thread-id>.md for me to review before it goes back.
```

Here `/write-query` is the Data plugin skill that reads the warehouse model, writes the SQL and answers the question. Each hour, Claude Cowork picks up new questions and saves a draft answer to that folder for you to review before it goes back.